Who handles the token and certificates, you or the stack? For a Claude Platform MCP tunnel (research preview) authenticating to the Tunnels API, supplying static credentials yourself means a tunnel token from the Console plus a server certificate signed by a CA you registered there; this is the manual route. Letting the stack mint short-lived API tokens from your identity provider, fetch the tunnel token, and create and register the CA certificate is the recommended route: programmatic access via Workload Identity Federation.